**Q: Betas usually cover just the newest releases, so the advisor tool on Anthropic-managed Google Cloud is limited to 5.x Opus and Sonnet, isn't it?**

No, 4.x versions are included. On Claude Models on Google Cloud (Anthropic managed), the advisor tool in the Messages API (beta) lists six Opus models: Claude Opus 4.6, 4.7, 4.8, 5, 5.5 and 5.6. It also lists four Sonnet models: Claude Sonnet 4.6, 5, 5.5 and 5.6.

The tool lets an executor model consult a more capable advisor model mid-generation. One model on that list to check is Claude Opus 5.6, a Covered Model. It requires 30-day data retention, including when it acts as the advisor, unless your organization qualifies to use it with zero data retention. Otherwise the request fails.